**Why the Telegram Plugin for Claude Code Gates Its Messages**

The Telegram plugin in the anthropics/claude-plugins-official repository connects a Telegram bot to a Claude Code session through an MCP server. A Telegram bot is publicly addressable: anybody who learns its username can send it a direct message (DM). With no gate in place, those messages would flow straight into the assistant session, so the plugin applies an access model that decides which senders get through.

The default mechanism is pairing. A DM from an unknown sender is dropped, and the bot answers with a 6-character code. The owner then decides from the assistant session:

```
/telegram:access pair a4f91c
/telegram:access deny a4f91c
```

The first command approves the sender, adds them to the `allowFrom` list and sends a confirmation on Telegram, after which their messages pass through. The second discards the pending code, and the sender is not notified.

All access state lives in one file, `~/.claude/channels/telegram/access.json`. The `/telegram:access` skill commands edit it, and the server reads it again for every inbound message. An approval therefore takes effect without a restart.

Static mode changes this. With `TELEGRAM_ACCESS_MODE=static` set, the configuration is pinned to whatever was on disk at boot. Pairing requires writes at runtime, so it is unavailable in static mode.